Anthropic's claude-for-legal repository includes a vendor-agreement-review skill that examines how a liability cap interacts with its carveouts, the claims that sit above the cap. Its example is a $100K cap paired with uncapped indemnity for data breach, IP and confidentiality, which it calls functionally uncapped for the claims that actually arise in SaaS disputes. Claude is instructed to enumerate what sits above the cap and what sits below it, then assess whether the capped surface is meaningful or nominal for that vendor's risk profile.